**Code review: reading a vault on Claude Platform on AWS**

A teammate ported a shell script to Claude Platform on AWS. The script calls Retrieve a Vault, a beta Claude API endpoint, to look up a Claude Managed Agents vault, which is where credentials are stored for agents to use during sessions. The submitted version:

```bash
curl https://aws-external-anthropic.$AWS_REGION.api.aws/v1/vaults/$VAULT_ID \
    -H 'anthropic-version: 2026-10-21' \
    -H 'anthropic-beta: managed-agents-2026-04-01' \
    -H "Authorization: Bearer $ANTHROPIC_API_KEY"
```

**URL: approved.** The host `aws-external-anthropic.$AWS_REGION.api.aws` and the path are right for this platform.

**Authentication: change requested.** The bearer line is left over from the direct API. On Claude Platform on AWS, curl signs the request using `--aws-sigv4` with the value `aws:amz:$AWS_REGION:aws-external-anthropic`, and `--user` supplies the access key ID and secret access key joined by a colon.

**Headers: change requested.** Anthropic's AWS example sends two that the draft lacks: `x-amz-security-token`, holding the AWS session token, and `anthropic-workspace-id`, holding the workspace ID. The endpoint marks `anthropic-workspace-id` (string) as optional, as it does `anthropic-version` (string) and `anthropic-beta` (an array of AnthropicBeta values). The AWS example includes all three, and the script should match it.

The revised call:

```bash
curl https://aws-external-anthropic.$AWS_REGION.api.aws/v1/vaults/$VAULT_ID \
    -H 'anthropic-version: 2026-10-21' \
    -H 'anthropic-beta: managed-agents-2026-04-01' \
    --aws-sigv4 "aws:amz:$AWS_REGION:aws-external-anthropic" \
    --user "$AWS_ACCESS_KEY_ID:$AWS_SECRET_ACCESS_KEY" \
    -H "x-amz-security-token: $AWS_SESSION_TOKEN" \
    -H "anthropic-workspace-id: $ANTHROPIC_AWS_WORKSPACE_ID"
```